# Design note: governing AI agents with Claude Compliance API integrations

**Context.** On Claude Enterprise, the Claude Compliance API exposes session content from Cowork and Claude Code, including prompts, responses and tool call content, along with chats and activity feed events. Agent governance built on that data breaks into four concerns, and a different integration illustrates each.

**Inventory and risk.** KnowBe4 Agent Risk Manager takes stock of AI agents and Claude usage, then traces activity back to a human, system or agent source. The risks it detects include prompt injection, sensitive information disclosure, excessive agency and unbounded consumption. Nothing has to be installed on devices. General availability is planned for November 2026, so any schedule that relies on it should account for that date.

**Access.** Linx Security governs access for three kinds of identity in Claude: human, non-human and agent. It provides visibility, risk detection, access reviews and least-privilege enforcement.

**Record of actions.** Forever adds Claude Enterprise conversations and activity logs to its record of agent activity. With that record, security teams can see what Claude agents and chats are doing, hold them to their own security standards and investigate risky actions.

**Single view.** Geordie AI is an agentic security and governance platform that already covers the Claude suite, Claude Code and Claude Cowork included. The Compliance API extends it across the full Claude Enterprise deployment surface, giving security and compliance teams one view of every Claude use case and activity, plus controls to govern it.

**Prerequisite.** In a Claude Enterprise organization, the Primary Owner alone can enable the Compliance API, so that step comes before any vendor connection.